**My computer use agent keeps clicking up and to the left of its targets. I send half-size screenshots. What units are the coordinates in?**

They are pixels in the screenshots your driver returns. With the beta computer toolset in the Anthropic Python and TypeScript SDKs (`BetaAbstractComputerToolset20260801`), that holds for every point Claude sends: each `coordinate`, each `start_coordinate`, and both corners of a `zoom` `region`. The SDK hands those values to your driver's tool methods unchanged and does no scaling.

So if your screenshot is 1280x720, a `coordinate` of `[640, 360]` is the center of that image. Used directly on a 2560x1440 display, it lands in the upper-left part of the screen instead of the middle. Your driver has to convert the point to display pixels itself.